**Getting skills loaded at subagent startup**

To have a Claude Code subagent begin its work with particular skills already loaded, the subagent has to be a custom one. Delegating to a built-in agent such as Explore or Plan won't achieve this, since built-in agents do no preloading. Define a custom subagent instead, and list the wanted skills in the `skills` field of its agent file.